An IT technician is preparing a laptop for a new hire who starts Monday on a project that embeds Zoom calls in a Windows app. She needs a checklist of what must be ready.

The zoom-meeting-sdk-windows skill, in the Zoom plugin of Anthropic's knowledge-work-plugins repository, lists five prerequisites for the Zoom Meeting SDK for Windows:

- a Zoom app with Meeting SDK credentials (Client ID and Secret)
- Visual Studio 2019/2022 or later
- Windows 10 or later
- a C++ development environment
- vcpkg for dependency management

The skill installs vcpkg with these PowerShell commands:

```powershell
git clone https://github.com/Microsoft/vcpkg.git C:\vcpkg
cd C:\vcpkg
.\bootstrap-vcpkg.bat
.\vcpkg integrate install
```

The SDK authenticates with a JWT token, which goes in the project's `config.json` as `sdk_jwt`. For generating that token, the skill points to a different skill, zoom-oauth.